**Worked Example: Reading a $100K Cap**

Suppose a SaaS agreement caps liability at $100K and leaves indemnity for data breach, IP and confidentiality uncapped. This is the illustration used by the saas-msa-review skill in the Commercial Counsel plugin of Anthropic's claude-for-legal repository. Three of the skill's instructions to Claude apply.

*What does the cap reach?* The review must say whether it covers all liability or direct damages alone, and it must spell out the treatment of both direct and indirect or consequential damages. The skill's reason is that a 12-month aggregate cap and a 12-month direct-damages cap with consequential damages uncapped are completely different positions.

*What lies outside it?* Carveouts are the claims that sit above the cap, and the review lists them separately from what is actually capped. The skill regards this example as functionally uncapped for the claims that actually arise in SaaS disputes. Its model wording ends with a judgment call:

"The cap covers [general contract breach]. Data breach, IP indemnity, and confidentiality are carved out and uncapped. For this vendor's risk profile, the capped surface is [meaningful / nominal]."

*Will the related terms hold under the governing law?* The skill's jurisdiction delta check lists three divergences near these clauses. Consumer exclusions are constrained by EU and UK unfair contract terms rules (UCTA 1977, Consumer Rights Act 2015), and some US states limit exclusion of gross negligence or willful misconduct. Indemnification for the indemnitee's own negligence is void in some states. "Perpetual" confidentiality is limited to a reasonable period in some jurisdictions. All three carry the tag `[jurisdiction — verify]`, and the plugin's output remains a draft for attorney review.